A plan written by Opus in a Claude Code session does not need to be copied or restated when Sonnet takes over the execution. All of Opus's output remains visible to Sonnet, because changing the model mid-session does not clear the conversation. That continuity is what supports the pattern of planning with Opus and executing with Sonnet, whether the user changes models by hand with `/model` or uses the built-in `/model opusplan`.